# Decision guide: Claude Platform on AWS or Claude in Amazon Bedrock

Two API offerings deliver Claude through AWS. Claude Platform on AWS is run by Anthropic, which also serves as inference data processor and manages rate limits and quotas. Claude in Amazon Bedrock has two endpoints, `bedrock-mantle` and `bedrock-runtime`, and AWS fills each of those roles on both. Four questions help separate them.

**Does the organization require FedRAMP High, or need AWS to be the sole data processor?** If so, choose Claude in Amazon Bedrock. It runs entirely on AWS-controlled infrastructure with AWS as the operating party.

**How soon are new features needed?** Claude Platform on AWS typically receives a feature on the same day as the first-party Claude API, although some feature limitations apply. On either Bedrock endpoint, availability follows the Amazon Bedrock release schedule.

**Does the project depend on a beta feature?** Claude Platform on AWS passes betas through by way of `anthropic-beta` headers, again subject to feature limitations. Bedrock offers only the betas that it supports. The request names them in the `anthropic-beta` header on `bedrock-mantle`, and in the `anthropic_beta` field of the InvokeModel request body on `bedrock-runtime`.

**Must it be a single platform?** No. Workloads can run on more than one platform and fail over between them. The capacity pool behind Claude Platform on AWS is distinct from the first-party Claude API's and from Amazon Bedrock's, so a team can run a workload on Claude Platform on AWS and keep Bedrock or the first-party API as a failover target.